**Working folder for a competitive teardown in Claude Cowork**

The working folder is a folder on your machine that you point Claude at, shown in Cowork's chat bar (for example, `Product / competitive / q2`). For a competitive teardown in Claude Cowork, drag in your product overview doc and last quarter's positioning one-pager. Competitor screenshots or pricing PDFs you have already collected are optional additions. Claude reads its inputs from this folder and writes the matrix and the gap brief back to it.